An admin panel for a catering-proposal tool shows each caterer's link identifier but keeps credentials in a separate store. Its developer begins building a lookup to fetch the credential, believing that ending a link requires one.

The lookup isn't needed. The Claude Platform OAuth revocation endpoint, `https://auth.claude.com/v1/oauth/revoke`, follows RFC 7009 (token revocation) and also takes IDs. A request names one of three things:

- `token`, an OAuth token
- `connection_id`, the `ocon_` ID of a link to your app
- `user_profile_id`, the ID of the record standing for that caterer in your Claude organization

Sending none, or more than one, returns `invalid_request`. The same error appears when a user profile has too many connections for one request; some might have ended, and the rest are ended by `connection_id`. Each request also needs client authentication in its body.

This Beta Service can change and might not be suitable for production use.